**After changing the operator service account, who needs a new approval?**

Swapping your app's operator service account matters for customers whose OAuth tokens you use and whose connection has a refresh token. Other events lead to the same place: a refresh token approaching its 1-year expiry, a lost or leaked refresh token, and a lost response from the code exchange. So does an `invalid_grant` result or a failed refresh that made you stop refreshing, once a suspension and a cause on your side are ruled out. In Linked billing, part of the Claude Platform OAuth beta, the remedy for each is linking the customer again.